Error handling for the Claude Enterprise Plugins API needs a fallback based on HTTP status. Suppose a `409` arrives with a code your client has never seen: handle it as you would handle a `409` in general. An unfamiliar code on a `503` likewise gets your normal `503` handling. The fallback matters because new values might appear in `error.details.error_code`.